**A model turned off for one group still appears in Claude Desktop 3P**

A user can keep access to a model even though one of their groups' policies turns it off or omits it. This happens when a higher-ranked permission policy sets the model list or **Disabled models**, because the Enterprise Admin Console counts those two as one setting while merging policies. The lower-ranked restriction then doesn't reach that user. The list that holds regardless of ranking is the organization-wide **Disabled models** list.